**Q: Non-EFS end customer on Bedrock. Retained requests: do they land in my S3 bucket?**

They don't. On Amazon Bedrock, when an end customer isn't using Enterprise Frontier Safeguards (EFS) and their requests are retained, Amazon is the party that stores those requests, and Amazon reviews them.

Customer-controlled storage is what EFS provides. For an EFS end customer, a platform (a company serving Claude to its own customers) saves a bucket and key on that customer's Bedrock project, and whoever holds the bucket investigates Safety Cases. An end customer without EFS needs no project at all. The same rule applies to someone who leaves EFS or loses approval: without EFS, Amazon stores and reviews that end customer's retained requests.